**Q: `/ship` output: "there is nothing here to open one for". Meaning?**

Claude Code's `/ship` found no work to put in a pull request. You have no uncommitted changes, and on top of that, every commit on the current branch is already on the default branch, or merging those commits would change nothing there.

There are two ways out. If you haven't done the work yet, make a change. If the work exists but lives somewhere else, check out the branch that holds it. After either step, run `/ship` again with the same arguments so that it has something to open a pull request for.